**The Active filter**

**Active** is a filter for the sessions list in the Claude Code VS Code extension, available in Claude Code v2.1.271 or later. With it on, the list shows only sessions that need your input, are working, or are unread, plus the session in the Claude tab you last focused. It's a toggle at the top of the list; if the toggle isn't there, check **Active** in the **Filter by status** menu. Checking other entries in that menu at the same time adds every session that matches them. Archived sessions stay hidden while it's on.